# Decision guide: where to save a Claude Code skill

A skill in Claude Code is a folder holding a `SKILL.md` file of instructions, which Claude uses when relevant or which you run by typing its name after `/`. The place where you save that folder determines which sessions load it, so begin by asking who needs the skill.

**Only you, across every project on one machine.** Save a personal skill at `~/.claude/skills/<skill-name>/SKILL.md`. It loads in all your projects on that machine. It does not load in Cowork sessions or cloud sessions.

**You, including Cowork and cloud work.** Enable the skill for your claude.ai account. Account skills load in Cowork sessions, in cloud sessions, and in Claude Code terminal sessions where you sign in with that account.

**Everyone who works in one repository.** Put a project skill at `.claude/skills/<skill-name>/SKILL.md` in the repository. Sessions in that repository load it, and committing the folder gives teammates the same skill. For a project's cloud threads, check separately which threads load it.

**A whole team, across repositories.** Two routes reach this audience:

- A plugin stores the skill at `<plugin>/skills/<skill-name>/SKILL.md`. It loads wherever the plugin is enabled, and people invoke it as `/plugin-name:skill-name`.
- Managed settings carry an enterprise skill, saved at `.claude/skills/<skill-name>/SKILL.md` inside the managed settings directory. It loads for all users on machines where the organization deploys it.

As an example, a developer who writes a skill that summarizes uncommitted git changes for private use picks the home directory. If colleagues on the same codebase want it, the developer copies the folder into the repository's `.claude/skills/` and commits it.